**Switching on message threads: `thread` plus a beta header**

Message threads, in beta on the Claude Messages API, let the server hold a conversation for a short time so that later requests carry only new messages. Enabling them takes two additions to a `POST /v1/messages` call, a header and a body field:

```
anthropic-beta: message-threads-2026-08-12
```

```json
"thread": {"type": "create"}
```

The `create` value shown here opens a thread, and later turns use a `continue` value. Every request of the thread needs the header, including the later turns. What comes back is the same message object that the endpoint always returns.